The Drafts MCP server, a Model Context Protocol server listed among the Claude marketplace's plugins, gives an AI assistant programmatic control over several parts of the Drafts app on macOS. With it, an assistant can manage three kinds of things in the app: drafts, workspaces and tags. It can also run the app's actions. The listing summarizes this as "Manage drafts, workspaces, tags, and run actions programmatically."